Mobile browsers do not support four features of the Zoom Meeting SDK Web: sending screen share, virtual backgrounds, whiteboard editing and remote control. The troubleshooting guide in the partner-built Zoom plugin (anthropics/knowledge-work-plugins) recommends detecting mobile devices from the user agent and adjusting the UI, for example by hiding the buttons for those features.

```javascript
const isMobile = /iPhone|iPad|iPod|Android/i.test(navigator.userAgent);
if (isMobile) {
  // Hide unsupported feature buttons
}
```